The Survey Builder plugin for Claude, made by Jotform Inc., connects to `mcp.jotform.com`. A user connects a Jotform account to it, and the plugin then works with the forms that this user can access. Its scope is Jotform surveys, which it can create, edit and share.